Twine Security's AI digital employee is named Alex, and it uses the Claude Compliance API to bring identity governance to Claude Enterprise. Alex maps who has access and which roles, groups, and connectors those people hold. It flags risks, for example accounts that were provisioned outside the identity provider. Remediation is routed for human approval. Before Twine Security is connected, the Claude Enterprise organization's Primary Owner has to enable the Compliance API, since no other role can.